**My connection died halfway through a streamed reply. I figured the Claude SDK's thread helper would just retry on its own, but nothing happened. What's the state now?**

The helper for message threads (beta on the Claude API) has no automatic retry for a dropped stream. It holds on to the content blocks that finished and whatever text had arrived. If you carry on with a new message, that turn goes out as a new create request with the full conversation.

To resend the interrupted turn instead, call the send method without messages. That is `Send()` in Go and C#, `send_message()` in Ruby, and `send()` in the other SDKs. In Python, with the helper in `thread`:

```python
thread.send()
```

With a strict tool or a JSON output format, don't run any kept tool calls. Start a new thread that omits the partial response.